A data engineer named Hana launches Claude Code from a shell script that asks for very deep reasoning with `--effort xhigh`. She later points the script at Opus 4.6 and wonders whether she has to edit the flag too.

She can leave it alone. When the effort level you set (the setting that governs how much Claude reasons) isn't supported by the active model, Claude Code falls back to the highest supported level at or below the one you asked for. Opus 4.6 supports `low`, `medium`, `high` and `max` but not `xhigh`, so Hana's session runs at `high`. It does not step up to `max`.

Model support isn't the only limit. Her organization, or her own settings, can also cap the effort levels a model offers.